**Q: I'm trying to follow SEP-1046 and use JWT Assertions, but I can't find what goes inside the token or where the server gets my keys. Am I missing a page?**

Nothing is missing. SEP-1046, the Model Context Protocol (MCP) proposal created on 2025-07-23, encouraged JWT Assertions as per RFC 7523 for the OAuth client credentials flow but left two details unspecified. It did not say how to populate the JWT contents, and it did not say how to discover the client's JWKS URI, which is needed to validate the JWT. The proposal acknowledged that specifying both would be beneficial in future iterations, and held off until other RFCs able to define these profiles had matured. Later changes are not reflected in SEP-1046, so check the current MCP specification.